A publisher's agent is translating a user manual into German, Korean and Portuguese, with one script per language. Word arrives that the Korean launch is postponed. The editor wants that translation dropped and the other two left alone.

For Claude Managed Agents sessions with async tools (beta, header `managed-agents-2026-04-01`), the way to end only part of the primary thread's work is to ask. The client sends a `user.message` event such as "End the Korean translation and keep the others running." The agent can list the thread's open scripts and end one of them, and the server then closes that script's open calls.

This is a request, and the agent might not carry it out. If the script must end, the client sends a `user.interrupt` event, which also ends every other open script of the threads it reaches.